An outside counsel has pursued infringers of the same mark in several separate matters and wants to see all the letters together before drafting another. The ip-legal plugin in Anthropic's claude-for-legal repository allows this only under two conditions. First, the `Cross-matter context:` flag in the practice-level CLAUDE.md must be `on`; its default is `off`. Second, she has to ask explicitly, for example:

"show me every enforcement letter we've sent on this mark across matters"

The matter-workspace skill says a skill may read across matter folders only on such a request. Turning the flag on does not open everything all the time. Even then, the default is to load just the active matter, the one named on the `Active matter:` line, until she requests a cross-matter view.